**Five mistaken beliefs about the Access Transparency transparency log**

The transparency log (beta) is the signed, append-only record of Access Transparency events that eligible customers read through the Compliance API. Each belief below is wrong.

*"The log needs its own permission."* It has none. A key that can read the organization's Activity Feed, issued either for the organization or for its parent, reads the whole log, event fields in entry bundles included.

*"Log entries age out along with feed events."* The Activity Feed retains activities for 6 years. The log has no expiry, and Anthropic does not delete its entries, even after the organization itself is deleted, because removal is the very change the log is meant to reveal. The leaf fields stored in entry bundles last as long as the log does.

*"Turning off Access Transparency makes the log disappear behind a `404`."* The log of a disenrolled organization is still served from the same endpoints, and re-enabling the feature continues that same log. For a valid key, a `404` meaning "no readable log" covers three cases that are intentionally indistinguishable: an organization outside the key's scope, one that does not exist, and one whose log has not been created yet.

*"An entry without a matching feed event signals tampering."* The log is written before the feed serves the event, so a brief gap is expected. The log also never reveals an event early, since an event is appended only once it is eligible to be served. Events reach the feed within 2 business days of the access.

*"Verification depends on trusting `GET /inclusion` and `GET /consistency`."* Both are conveniences. Their hashes are verified against a signed checkpoint, and every proof can be computed from tiles.